**`BetaManagedAgentsBedrockSessionInitialEventParams`**

`BetaManagedAgentsBedrockSessionInitialEventParams` is a type in the beta Claude Managed Agents API for Amazon Bedrock. It describes an event sent to the `session` immediately after the session is created on Amazon Bedrock. Its definition has a single form, `BetaManagedAgentsBedrockUserMessageEventParams`, so an initial event takes the shape of that type.

```
BetaManagedAgentsBedrockSessionInitialEventParams = BetaManagedAgentsBedrockUserMessageEventParams
```